An agent pinned to `"us"` inference can't list a `"global"` agent or an unpinned agent among its predefined helpers in Claude Managed Agents (beta). The group has two valid states: all members share one `inference_geo` value, or all leave it unset. The group means the agent that delegates plus each entry in the `predefined_agents` lists, of which a `multiagent` configuration has one in `subagents` and one in `workflows`.